A backend developer asks Claude, in a Claude Code cloud session, to read a vendor's API reference page. The fetch fails because the host does not resolve, although the address opens fine in his own browser. He used to guess at typos or outages when this happened.

The tool involved is WebFetch, which Claude uses to retrieve web pages. Claude Code 2.1.312, released October 27, 2026, improved its errors in cloud sessions. A host that does not resolve is explained as possibly outside the allowed network domains, so Claude names the host to allow. The explanation says "possibly", so it points to a likely cause without proving it. He takes the host Claude named, checks whether it is among the allowed network domains, allows it if it is missing, and asks Claude to fetch the page again.